A research technician named Tomasz keeps instrument data on a shared workstation. He wants to catch forced deletions, wide-open file permissions and raw disk copies before Claude Code runs them, and he also wants a notice whenever a package gets installed.

The `/hookify` command file of the hookify plugin, in Anthropic's claude-plugins-official repository, suggests regular expressions for both goals. They belong in rules with `event: bash`, the event that matches Bash tool commands. For dangerous commands it suggests `rm\s+-rf|chmod\s+777|dd\s+if=`. For specific tools it suggests `npm\s+install\s+|pip\s+install`. The `|` lets one pattern cover several commands.

Tomasz's first rule could look like this:

```markdown
---
name: warn-dangerous-commands
enabled: true
event: bash
pattern: rm\s+-rf|chmod\s+777|dd\s+if=
action: warn
---

Dangerous command detected. Please check it before continuing.
```

A second file with the install pattern covers npm and pip.